**`predefined_agents` version pinning in Claude Managed Agents**

The `predefined_agents` lists under `subagents` and `workflows` in an agent's `multiagent` block name saved agents that it can hand work to. In Claude Managed Agents (beta), these lists are snapshotted with the rest of the agent's configuration when the agent is created or updated. Every referenced agent stays pinned to the version resolved at that moment, and later updates to its definition aren't picked up. The lists belong to the `multiagent_20261001` type, which Amazon Bedrock doesn't offer.